Prompt cache pricing on Claude Opus 5.6 sits on both sides of the $4 / MTok base input rate, where MTok means a million tokens. Writes are above it: a 5-minute (5m) cache write is $5 / MTok and a 1-hour (1h) cache write is $8 / MTok. Reads are far below it, at $0.20 / MTok. These figures are specific to Claude Opus 5.6.